**How to check the Zoom Meeting SDK for Windows skill against your SDK version**

The `zoom-meeting-sdk-windows` skill ships inside the partner-built Zoom plugin in Anthropic's `knowledge-work-plugins` GitHub repository. It covers the Zoom Meeting SDK for Windows, a native C++ SDK for embedding Zoom meetings in Windows desktop applications and headless bots. Before relying on its guidance, compare your SDK version with the one it was written for.

1. **Compare version numbers.** Every document in the skill is based on Zoom Windows Meeting SDK v6.7.2.26830. The skill cautions that another version may differ in three ways: the callback methods it requires, the error codes it uses, and how its API behaves.

2. **Verify required methods if the versions differ.** The skill says that all virtual methods must be implemented, including WIN32-conditional ones, and that SDK v6.7.2 requires 6 auth methods plus 9 meeting methods. For any version other than v6.7.2.26830, it advises searching the SDK headers directly:

```bash
grep "= 0" SDK/x64/h/*.h
```

This command prints the lines containing `= 0` in the `.h` files under `SDK/x64/h/`, and the skill uses it to confirm which methods are required.

3. **Look up error codes with the version in mind.** The Common Issues guide at `troubleshooting/common-issues.md` holds error code tables for six categories: SDKERR, AUTHRET, Login, BO, Phone and OBF. Those tables belong to the same v6.7.2.26830 document set, so the warning about differing error codes applies to them when you build against another release.